**Questions and answers about Claude API stream events**

*Does streaming mean making many requests to Claude?*
No. A streamed response from the Claude API is a single request. Claude replies right away with an initial response, which indicates that the request was received and that text generation is starting. A run of events follows, each holding a small piece of the overall response, and every one of them is part of that same request.

*Which event comes first, and which comes last?*
MessageStart comes first and MessageStop comes last. The full order is MessageStart, ContentBlockStart, ContentBlockDelta, ContentBlockStop, MessageDelta, MessageStop, with ContentBlockDelta repeating in the middle.

*What tells an application that a new message has begun?*
The MessageStart event does, since its meaning is that a new message is being sent.

*How do MessageDelta and MessageStop differ?*
MessageDelta signals that the current message is complete. MessageStop arrives after it and marks the end of information about that message.

*Does ContentBlockStart always introduce text?*
It does not. ContentBlockStart opens a new content block, and a block can contain text, tool use, or other content.

*Is ContentBlockStop the end of the response?*
ContentBlockStop concerns a block and says that the current content block has been completed. Two message-level events, MessageDelta and MessageStop, still come after it in the order of events.